**My teammate says the Messages API and Converse take the EFS IDs in identical places on Bedrock. True?**

They don't match on either ID. An Enterprise Frontier Safeguards (EFS) request to Claude on Amazon Bedrock names the end customer's project and the user profile linked to it, and each API has its own slots:

| API | Project ID | `user_profile_id` |
| --- | --- | --- |
| Messages | `anthropic-workspace-id` header | Body |
| `Converse` | `projectIdentifier` in the body | `additionalModelRequestFields` |

Streaming versions follow the same rows. With Messages, the project is a header even though its name mentions a workspace. With `Converse`, the project moves into the body and the profile goes inside `additionalModelRequestFields`. A missing or mismatched profile produces a 400 error.